Crash and error reports from Claude Desktop moved from Sentry to claude.ai in v18.19841.1 (2026-12-01), a breaking change for third-party (3P) deployments. After the move, blocking the Sentry hosts no longer stops the reports. Setting `disableEssentialTelemetry` to `true` stops them, and allowing `claude.ai` keeps them working. The Sentry hosts can be removed once every device has updated.